**Splitting up the "no value" amount**

An analyst sees cost with no tag value and wonders whether it belongs to any project. Requesting the Usage and Cost Analytics API report grouped by project and by project tag together answers that. The amount divides into rows that carry a project ID but no tag value and rows that carry neither, and both kinds are expected in this beta feature. That analysis doesn't cover a report with chat and session tags in which `tags.claude_apps` is `null`, which is diagnosed separately.